**`anthropic-user-profile-id`: absent versus wrong**

The `anthropic-user-profile-id` header names the customer's user profile in Claude Platform linked billing (beta), and the Claude API reports its two failure modes differently.

| Problem | Response |
| --- | --- |
| Header omitted while `bill_to: "user_profile"` is set | 400 `user_profile_required` |
| ID is malformed or isn't one of your organization's user profiles | `400 invalid_request_error`, no error code |

Sending the customer's user profile ID fixes either one. Requests that use a customer's access token don't need the header.